**Comparing the two skills in Email Campaigns & Newsletters - Poptin**

Two skills ship with the Email Campaigns & Newsletters - Poptin plugin, alongside a connector called Poptin Email Campaigns that connects to mcp.popt.in. A skill here is a named part of the plugin that handles a particular group of tasks. The plugin's listing on claude.com divides the work between them as follows.

| | analyze-poptin-email-campaigns | manage-poptin-email-campaigns |
|---|---|---|
| Listed tasks | Review campaign performance; inspect saved segments | Create, edit and design campaigns; review launch readiness; send tests; send or schedule campaigns; pause, resume or delete existing campaigns |
| What it reviews | How Poptin email campaigns performed | Whether a campaign is ready to launch |
| Stated conditions | Uses the connected Poptin account | Tests are approved tests; sending or scheduling happens with confirmation |

Both descriptions use the verb "review," but for different things. In analyze-poptin-email-campaigns the review concerns performance, while in manage-poptin-email-campaigns it concerns launch readiness.

The skills also differ in the kind of action they describe. Everything listed for the analyze skill is a form of looking: reviewing results and inspecting segments saved in Poptin. The manage skill's list includes actions that make or change something, such as building a new campaign, editing or designing one, sending it, scheduling it, pausing it, resuming it or deleting it. Two qualifiers appear in that list. The test emails it sends are described as approved, and campaigns are sent or scheduled with confirmation.